To record whether a designed binder is predicted to be a blocker, each design receives a "predicted blocker yes/no" verdict. The numbers reported with it are the footprint overlap fraction and either the clash volume or the count of clashing atoms, taken from a superposition test against the natural partner or known ligand complex. In the dossier template of Anthropic's binder-gauntlet skill, these results make up the Function section.